A hand-off, in Anthropic's "A guide to the anatomy of effective commerce agents," means a domain agent takes over a task and works with the user directly through its own loop until the task is done. The guide says this can be the right move when a domain such as pharmacy or financial services already runs a purpose-built agent with its own compliance surface. It differs from delegation in who owns the conversation. Delegation keeps the orchestrator as the user's counterpart, bouncing the domain agent in and out within a single turn and degrading on every exchange.